Five decisions shape how an organization rolls out Claude Enterprise, and those choices can be written down in a rollout plan. An admin who wants to learn what the five decisions are and how to capture them in a plan can take a course at their own pace. Claude Academy presents this self-paced admin course under the heading "Make your rollout decisions."